A contract-review app loads a long agreement at the start of each session. Halfway through, a reviewer switches to summary mode, and editing the top-level `system` field forces everything after it out of the cache.

On supported Claude models such as `claude-opus-5-6`, the Messages API accepts a mid-conversation system message, a `role: "system"` entry inside `messages`. Pair it with prompt caching by placing `cache_control` on the last block that stays identical across requests. That can be the end of the top-level `system` field, the end of the tool definitions, or a stable point in the history. Append the system message after that breakpoint:

```json
[
  {
    "role": "user",
    "content": [
      { "type": "text", "text": "Review this agreement: ...", "cache_control": { "type": "ephemeral" } }
    ]
  },
  { "role": "assistant", "content": "..." },
  { "role": "user", "content": "What about termination?" },
  { "role": "system", "content": "Answer in brief summaries from now on." }
]
```

The prefix hash is unchanged, so the cache still hits.